# Code review: a proposed revision to an Agent Skill's `SKILL.md`

After a round of evals on a `csv-analyzer` Agent Skill, the author proposed adding these lines to `SKILL.md`, the file holding the skill's instructions:

```markdown
- For sales_2025.csv, put the months in chronological order.
- ALWAYS label both axes. NEVER leave an axis blank.
- Write a helper script to build the chart.
- Save an intermediate file after every step.
```

**Line 1: too narrow.** This patches a single test file. The skill will face many prompts beyond the test cases, so a fix should address the underlying issue broadly. State how to order time periods in any dataset.

**Line 2: give the reason.** Instructions that explain themselves, in the shape "Do X because Y tends to cause Z", work better than capitalized commands, because a model that understands the purpose complies more reliably. Try: "Label both axes, because readers cannot interpret the bars without knowing what they measure."

**Line 3: bundle it.** The test runs each wrote a similar chart builder independently. Repetition of that kind, whether a chart builder or a data parser, signals that the script belongs in the skill's `scripts/` directory.

**Line 4: remove.** The run transcripts show that these intermediate files are never needed. Instructions that produce wasted work, such as unneeded intermediate outputs or unnecessary validation, should be deleted.

**Overall.** Keep the skill lean, since fewer, better instructions often beat exhaustive rules. If the pass rate plateaus while the rule list grows, suspect an over-constrained skill and test whether results hold or improve with some instructions removed.